**Same-sized requests, twenty percent off the base rate**

A patent search tool was specced against the numbers for Claude Mythos 5: enormous prompts, long answers and deep reasoning by default. The product owner now wants lower costs and more recent knowledge without resizing any request.

Claude Fable 5.2 lines up on each of those dimensions. Like Claude Mythos 5, it has a 1M-token context window, 128K max output, adaptive thinking that is always on, and a default effort of `high` on the Claude API. Effort is the parameter that steers how much the model thinks.

Price and knowledge differ. Claude Fable 5.2 costs $8 input and $40 output per million tokens, where Claude Mythos 5 costs $10 and $50. Its reliable knowledge cutoff is June 2026, five months past January 2026. Claude Mythos 5 is also restricted to organizations verified through Anthropic's programs.